**Q: Fetched pages are eating my token budget. I ask Claude for one figure from a huge report and the whole thing lands in context. Any fix?**

Use dynamic filtering in the web fetch tool on Claude Platform. With it, Claude can write and run code that filters the fetched content before it reaches the context window, keeping the relevant information and discarding the rest. Token consumption drops while response quality is maintained. You need two things. The model must be Claude 4.6 or later, or Claude Mythos Preview. The tool version must be `web_fetch_20260209` or later, such as the latest, `web_fetch_20260318`. The basic `web_fetch_20250910` version has no dynamic filtering.